A logistics firm's route-planning agent needs only a couple of outside services, yet its sandboxes can connect to the whole public IPv4 internet. The platform team wants a short list of permitted hosts. They self-host Claude Managed Agents (beta) with the `cma-sandboxes` Helm chart, which runs one pod per session, and they have one cluster on Google Kubernetes Engine (GKE) and another on Amazon EKS.

On GKE with Dataplane V2, the chart offers an allowlist. Setting `egress.mode` to `fqdnGke` restricts a sandbox's connections to port 443 on the hosts named in `egress.fqdnGke.hosts`:

```yaml
egress:
  mode: fqdnGke
  fqdnGke:
    hosts:
      - api.anthropic.com
      - maps.example.com
```

The EKS cluster can't use this. On other clusters, and on GKE clusters that lack Dataplane V2, the default is the only egress mode. That default allows the public IPv4 internet and blocks private ranges, the cloud metadata server, and the addresses in `egress.clusterCIDRs`.